A log line from a failed Compliance API call may read: "The Compliance API is on for this organization and off for its parent organization, and this key is not restricted to this organization. Create a new key restricted to this organization." That text belongs to a 400 of type `invalid_request_error`. To match it in code without depending on the wording, read `error.details.error_code`, where the value is `api_key_not_restricted_to_organization`.